**Q: Is Code Mode in Claude Code subscription-only? Asking because we authenticate through Microsoft Foundry.**

No subscription is needed. Code Mode is available on every provider that Claude Code works with: Claude subscription, Anthropic Console, Amazon Bedrock, Claude Platform on AWS, Google Cloud (Anthropic managed), Google Cloud (Google managed), and Microsoft Foundry.

Two caveats come with it, on Foundry and everywhere else. Code Mode is experimental, and requirements apply. Provider support alone therefore doesn't guarantee that you can use it, so check that your setup meets Code Mode's requirements. Switching to a claude.ai sign-in wouldn't remove either caveat, because the Claude subscription carries both.